An online auction house reloads its tool definitions from a configuration file on every request. One afternoon a teammate removes the bid-history lookup from that file while Claude's script is paused waiting for lot details, and the developer wonders which version now applies.

The setup is programmatic tool calling on the Claude API: Claude writes code that calls the app's tools inside a code execution container, using tool version `code_execution_20260120` or later. The `tools` sent on the continuation request, the one carrying the `tool_result`, are the definitions that Claude and the running code can use for the rest of the turn. A list reloaded without the bid-history lookup leaves both without it. The developer should capture the `tools` array when the turn starts and send that same array on each continuation, code execution tool included.